**`NPM marketplace sources not yet implemented`**

Claude Code shows this error when `extraKnownMarketplaces` contains a marketplace whose location is given as an npm `package`. Putting the same kind of object in a policy list raises no parse error and has no effect: it allows nothing in `strictKnownMarketplaces`, since nothing registers such a marketplace, and it blocks nothing in `blockedMarketplaces`. The type behind all three outcomes is the `npm` marketplace source, which `claude plugin marketplace add` doesn't produce.